The month-end-prep skill in Anthropic's Small Business plugin lists what never enters the close packet, the report that gets forwarded to accountants and lenders: employee names, rates, hours, deductions, home addresses and any per-person amount. The payroll connector returns these details, but the close does not need them and does not reproduce them.